**Q: Is Anthropic's VC program just for early-stage funds whose companies already run on Claude?**

No, the intended applicants are broader than that on both counts. The Anthropic VC Partner Program is meant for venture capital firms that invest in AI-native startups across stages, so it isn't framed around early-stage investing alone. On adoption, Anthropic describes two kinds of portfolio companies that fit: those already building on Claude and those eager to adopt it. A firm whose AI-native startups haven't yet started with Claude but are keen to do so still matches Anthropic's description of who should apply.